Problem, method, expected answer: that three-part layout is how a solved case should appear in a prompt meant to guide Claude's reasoning. A prompt about unit conversions, for instance, could state a quantity to convert, describe the procedure, and give the correct result, then repeat the pattern with other cases. Claude 4.6 and later models and Claude Haiku 4.5 let such cases shape how they handle comparable problems inside their own thinking blocks. Prompts built this way use multishot worked examples.